"How Carta Healthcare gets AI to reason like a clinical abstractor" is an article that Anthropic published on April 8, 2026. It belongs to a then-new series called "How startups build with Claude," which highlights how hypergrowth organizations are transforming their industries with AI. The article shares engineering lessons from the creation of Lighthouse, Carta Healthcare's clinical data abstraction platform, which turns patient records into registry-ready data. It argues that context engineering, the work of deciding what information a model is given, matters as much as model capability when a team builds AI-powered systems at scale.